**Our team puts cost codes on claude.ai chats. Can I pull those through the Compliance API?**

Yes. In eligible Claude Enterprise organizations, users can set tags, such as a cost code, on any claude.ai chat that isn't in a project. Two Compliance API endpoints return them: List chats, which pages through chat metadata, and Get chat messages, which fetches one chat's content. Both include a `tags` object in which each tag key maps to that tag's current value:

```json
"tags": {
  "cost_code": "CC-4410"
}
```

You call these endpoints with a Compliance Access Key that has the `read:compliance_user_data` scope. Not every Enterprise organization is eligible for tags; the Claude Help Center article "Track spend by cost code with project tags" explains how to check.